To scan one particular pull request from a local machine, rather than through a GitHub Actions workflow, a developer using the Claude Code Security Reviewer should consult the evaluation framework documentation. The README of anthropics/claude-code-security-review points there for local runs of the scanner against a specific PR, and the file's path in the repository is `claudecode/evals/README.md`.